Helping programmers code faster, more accurately and with greater enjoyment is the aim that Anthropic's customer case study gives for one IDE maker's use of Claude, accessed through Amazon Bedrock. Claude serves both that company's AI-enhanced development tools and its AI coding agent, Junie. The company, a medium-sized European software firm described as a leader in integrated development environments, is JetBrains.